By mid-semester, a thesis-advising chat on `claude-opus-5-5` has filled up a second time. It already begins with one summary, and the developer is unsure whether to stack a new one beside it.

Compaction on the Claude API (beta, header `compact-2026-09-04`) can run again. The new compaction block covers the old summary along with every message after it in the compaction request. Turns left out of that request become kept turns of the new block, meaning they follow it on later requests.

```text
compaction request: old block + chapters 2-3 discussion
left out:           latest feedback turns
next request:       new block + latest feedback turns + new user message
```

If a turn is kept through both rounds, its thinking blocks stay valid only when both compactions ran on a model with preserved thinking, one that checks earlier thinking against its original conversation.